**Getting Bash instead of PowerShell on Windows**

Owen maintains an open-source library and thinks in Bash. On his new Windows desktop he notices that his AI coding assistant, Claude Code, uses PowerShell for shell work, and he would prefer Bash.

The missing piece is Git for Windows. On native Windows, meaning outside WSL, Git for Windows is recommended so that Claude Code can use the Bash tool. When Git for Windows is not installed, Claude Code uses PowerShell as the shell tool instead, which explains what Owen sees. He can download it from https://git-scm.com/downloads/win.

His co-maintainer runs Claude Code inside WSL and asks whether she should install it too. She can skip it, because WSL setups do not need Git for Windows.